**What is Apollo, and where does Claude fit into it?**

Apollo is an end-to-end sales engagement platform, the kind of software that helps companies find, engage and convert prospects. It combines AI-powered personalization with sales outreach and serves thousands of sales teams, ranging from startups to enterprise teams. According to Anthropic's customer story about Apollo, the company uses Claude to power its AI messaging. Apollo turned to AI writing because its customers needed outreach that was genuine and relevant, and scaling personalization without losing quality had remained hard to do.